A freelance media buyer, Jonas, is deciding whether one plugin covers his whole week of Facebook, Instagram and TikTok work, from strategy to launches. He wants to see its parts laid out.

The Adspirer Social Ads plugin in the Claude marketplace includes six skills, each aimed at a part of Meta and TikTok advertising:

- `adspirer-paid-social` plans and coordinates the advertising.
- `adspirer-social-ad-creative` writes and refreshes ad creative.
- `adspirer-social-ads-optimization` finds wasted spend and improves budget pacing.
- `adspirer-social-ads-performance` analyzes campaign performance read-only.
- `adspirer-social-ads-tools` discovers and calls the advertising tools through the Adspirer Social Ads connection.
- `adspirer-social-campaign-launch` plans and creates campaigns.

Jonas can match these six against his own tasks. They come with the plugin when he adds it to Claude.